**Does the end-customer ZDR eligibility check cover every Claude model? And what happens to customers who fail it?**

It covers certain models, not the whole lineup. The check is how a platform on Claude Platform determines which of its own customers ("end customers") may be offered zero data retention (ZDR). On the models it covers, the rule for end customers who aren't eligible is firm: you must use standard data retention for them. In practice, first confirm whether the model you serve is one the check applies to. If it is, eligible end customers can be offered ZDR, and all the others stay on standard data retention.